A new data-room upload tagged "low priority" can still be the side letter that changes the deal. Anthropic's README for the `diligence-grid` managed-agent template gives this warning about watch mode, which sees only metadata and previews of each upload instead of the whole document, and concludes that the watch report is a queue and should not be used as a filter. Chosen per steering event, watch mode tracks uploads since a cutoff, sorts them into the deploying team's request-list categories, and raises flags for Material Contracts, Litigation and IP.